# Beyond Plain Fields: The Ruby SDK's Schema Vocabulary

A model class in the Anthropic Ruby SDK is a subclass of `Anthropic::BaseModel` that describes the JSON Claude should return under structured outputs, a stable Claude API feature whose supported models include Claude Opus 5.6 (`claude-opus-5-6`) and Claude Sonnet 5.6 (`claude-sonnet-5-6`). Simple fields need only a name and a type. For richer schemas the SDK adds four definition features.

The first is a keyword. `doc:` attaches a description to a field, which makes the schema more informative. The other three are types. `Anthropic::ArrayOf[T]` declares a typed array. `Anthropic::EnumOf[:a, :b]` declares an enum, a field limited to the listed values. `Anthropic::UnionOf[T1, T2]` declares a union, a field that may be any one of the listed types, and it is mapped to `anyOf` in the JSON schema.

Enums and unions are easy to confuse because both offer alternatives. An enum chooses among *values*, and a union chooses among *types*. A model for a parcel shows all four features:

```ruby
class Parcel < Anthropic::BaseModel
  required :speed, Anthropic::EnumOf[:standard, :express]
  required :weight, Anthropic::UnionOf[Float, String], doc: "kilograms, or the label's wording"
  required :contents, Anthropic::ArrayOf[String]
end
```

Here `speed` must be `standard` or `express`, while `weight` may be a number or a piece of text.

The class also shapes what comes back. After a call that uses `output_config: { format: Parcel }`, `message.parsed_output` holds the response as a `Parcel` instance. Nested models are instantiated as well. For an `Output` model that contains an array of `FamousNumber` models, the parsed result looks like `#<Output numbers=[#<FamousNumber value=3.14159... reason="Pi is...">...]>`.